Someone who wants a Webflow URL audited for weak spots in search engine optimization (SEO) or lead capture can find a plugin for that purpose in the Claude marketplace on claude.com. The listing says that it takes the gaps found in either area and turns them into practical changes. The plugin goes by the name Webflow SEO & Lead Generation – Automations.app.